`workspace_spend_limit_created` is a Compliance API activity type meaning that a workspace-level API spend limit was created. `GET /v1/compliance/activities` returns it as a `WorkspaceSpendLimitCreated` object. Five optional, nullable fields describe the event: `limit_action`, `limit_usd`, `request_source`, `tagged_spend_limit_id` and `workspace_id`. Of these, `limit_usd` is a number, and `request_source` is `"admin_api"`, `"console"` or `"unspecified"`.